Claude Code worked yesterday on Ingrid's Windows laptop. It has just updated, and now the DevOps engineer sees `'claude' is not recognized`. A teammate in the same position sees `Couldn't start C:\Users\you\.local\bin\claude.exe`, with his own user name in the path.

For either message right after an update, the first step is to look for `%USERPROFILE%\.local\bin\claude.exe`. What follows depends on the answer:

- If the file is there and the message is "not recognized", verify PATH, the list of folders the shell searches for commands.
- If the file is there and the message is "Couldn't start", apply the fix that the message itself gives.
- If the file is gone, restore it from its backup, a file in the same folder whose name starts with `claude.exe.old.` and ends in a numeric timestamp.